**Writing the compatibility notes for an open-source plugin**

The maintainer of a note-taking plugin added the ability to continue long answers after a pause. Users connect through many providers, so the README must say where that works.

The capability is Resumable Messages, which is in beta behind the `resumption-2026-10-08` header. It is available in beta on these platforms:

- Claude API
- Claude Platform on AWS
- Microsoft Foundry
- Claude Models on Google Cloud (Anthropic managed)
- Claude Models on Google Cloud (Google managed)
- Amazon Bedrock
- Amazon Bedrock (bedrock-runtime)

The Bedrock entries need footnotes. Neither option offers Resumable Messages in AWS GovCloud. On bedrock-runtime, the feature works through InvokeModel only and not through Converse, so the plugin's adapter for that platform has to call InvokeModel when it enables `resumption`.